Two colleagues tested the same five speed ideas on a product-description writer built on the Claude API, each keeping winners as they went. They started from opposite ends of the list and reached different verdicts.

The cause is their method: each idea was compared against whatever had been kept so far, so the order decided what passed. A measured latency search avoids this. Caching is settled first, and model, effort and thinking are swept together. Every other lever in the plan then gets one measurement against the baseline, the current setup, and never against the changes already kept.

The measurements follow the order given by the workload's profile, and each uses the cheapest route that can see the change. Each lever ends with a status (kept, can't tell or dropped) and a one-line reason. Stacking is tested afterward, in combinations.